A job on an MCP server that takes hours doesn't have to fit inside the usual MCP tool time limit in Claude Managed Agents (beta). Given a session with async tools and a server that supports protocol version `2026-07-28` plus the relevant extension, the server can choose to run the call so that it stays open for as much as 24 hours. The agent carries on with other work, and the result goes to the script at the end. Such a call is an MCP Task, and the extension is the MCP Tasks extension.